# Conversation: two engineers read the Claude Opus 4.5 notice

Priya and Tom maintain a service that calls the Claude API. They talk in early December 2026.

**Tom:** Our settings say `claude-opus-4-5`. The November 23 notice lists `claude-opus-4-5-20251101`, so are we affected?

**Priya:** We are. The shorter string is the same Claude Opus 4.5 model's ID without a date, and the retirement includes it. Anthropic set January 22, 2027 for both IDs on the Claude API. Until then the model is deprecated, meaning it works but isn't recommended. Once it's retired, requests fail.

**Tom:** Two replacements were named. Do we flip a coin?

**Priya:** No, there's a rule. Claude Opus 5.6, `claude-opus-5-6`, is the default. An organization that can't meet that model's data retention requirement goes to Claude Opus 5.5, `claude-opus-5-5`.

**Tom:** Then I can't begin until someone has read that requirement.

**Priya:** You can begin on much of it. The Claude Opus 5.6 migration guide lists what to change, and most of those changes apply to Claude Opus 5.5 too.

**Tom:** Most, but not all.

**Priya:** Correct. "What's new in Claude Opus 5.6" explains how the two differ, so read it before you settle the details.

**Tom:** The analytics team calls Claude Opus 4.5 through Amazon Bedrock. Should I send them the January date?

**Priya:** Don't. Amazon Bedrock is partner-operated, and so is Claude Models on Google Cloud (Google managed). Those platforms set their own dates, and the November 23 dates didn't cover them. The analytics team should check the Amazon Bedrock model tables.